Alex archives field recordings on a Linux desktop, where a plugged-in drive shows up under `/run/media`. When Claude Code tries `rm -rf /run/media/alex/USB/build`, it stops and cites a mounted drive path. Alex wants to know which other locations behave this way.

Claude Code's mounted drive prompt, present on macOS, Linux, and WSL, covers recursive `rm` commands and `/*` removals of listed path shapes. Every placeholder is exactly one path segment.

- Under `/media`: `/media/<user>`, `/media/<user>/<drive>`, and `/media/<user>/<drive>/<name>`. An example is `/media/alex`.
- Under `/run/media`: `/run/media`, `/run/media/<user>`, `/run/media/<user>/<drive>`, and `/run/media/<user>/<drive>/<name>`.

Alex's target matches the last shape, with `alex` as the user, `USB` as the drive, and `build` as the name. Approving the prompt lets the `rm` run. Depending on the permission mode, Claude Code may deny the command instead.